# Self-check: starting out safely with Claude Code

Decide whether each statement is true or false, then read the explanation.

**1. A new interactive terminal session of Claude Code asks you before every edit by default.**
False. The permission mode sets which actions Claude can take without asking, and the built-in starting mode for interactive terminal and VS Code sessions is auto mode, in which a classifier model reviews actions. Settings can change the starting mode, and earlier versions and other surfaces are separate cases.

**2. Piping a downloaded, untrusted file straight to Claude is a recommended way to inspect it.**
False. Piping untrusted content directly to Claude is something to avoid. You should also review suggested commands before approving them and verify any proposed change to a critical file.

**3. A virtual machine is recommended for running scripts and tool calls when content is untrusted.**
True, and especially so when they interact with external web services.

**4. Suspicious behavior can be reported from Claude Code.**
True. The command is `/feedback`.

**5. Consumer users can set their data training preference only once.**
False. They can change their privacy settings whenever they like at claude.ai/settings/privacy. Anthropic's other privacy safeguards include restricted access to user session data and limited retention periods for sensitive information.

**6. Max users and API users are covered by the same terms.**
False. The Consumer Terms apply to Free, Pro, Max and Ultra users, while the Commercial Terms of Service apply to Team, Enterprise and API users.